**Q: How often do conversations need to stall before the 1-hour prompt cache pays off over the 5-minute one on Claude Fable 5.1?**

Not often. Anthropic's measurement on a 20-issue triage job put the break-even at 3.1% of turns paused for Claude Fable 5.1 at its launch prices.

The measured costs on either side show the crossover. With no pauses, the 5-minute cache averaged $2.42 per session and the 1-hour cache $3.09. With 10% of turns paused, the 5-minute cache rose to $4.50 while the 1-hour cache cost $2.96.

That 3.1% compares only the two plain durations. A third setting, the 5-minute cache refreshed by `max_tokens: 0` keep-alive requests every 4 minutes, was cheaper than both on those two schedules.